**Three places a Go tool definition can come from**

A Go application on the Claude API may own a tool's code, open a session to an MCP (Model Context Protocol) server, or depend on an MCP server hosted elsewhere. The first two feed the Go SDK's beta tool runner, and the third points to a separate feature.

| Origin of the tool | What to use | Schema work |
|---|---|---|
| Your own Go function | `toolrunner.NewBetaToolFromJSONSchema` | Generated from `jsonschema` struct tags |
| An MCP session your app opens | `mcp.NewBetaTool(mcpTool, session)` | Handled by the SDK |
| A remote MCP server the API can reach | MCP Connector | Not done through the Go `mcp` package |

**Own function.** Tag the fields of the input struct, as in `jsonschema:"required,description=The city name"`, and the schema is produced automatically.

**Own MCP session.** Fetch the adapter first with `go get github.com/anthropics/anthropic-sdk-go/v2/mcp`. Two packages are then imported, both with paths ending in `mcp`, and an alias tells them apart:

```go
import (
    "github.com/anthropics/anthropic-sdk-go/v2/mcp"
    mcpsdk "github.com/modelcontextprotocol/go-sdk/mcp"
)
```

Range over `session.Tools(ctx, nil)` and hand each tool to `mcp.NewBetaTool` along with the session. The call returns an `anthropic.BetaTool` plus an error that must be checked. Converting MCP schemas or results manually is work to avoid, because the SDK already covers both.

**Remote server.** Ask whether the Claude API itself can reach the server. If it can, look at the MCP Connector.